**Legal review question: what terms cover Enterprise Frontier Safeguards?**

*Our counsel is reviewing EFS before we go further and asked which contract applies. I assumed it was a finished product with its own standalone terms.*

Enterprise Frontier Safeguards (EFS) is still in beta, so describe it to counsel as a beta feature. It's available under your organization's agreement with Anthropic. Examples of that agreement are the Internal use only terms, the Commercial Terms of Service (https://www.anthropic.com/legal/commercial-terms), and the Service Specific Terms (https://www.anthropic.com/legal/service-specific-terms). Those three are examples, so have counsel start from the agreement your organization actually holds with Anthropic.